# How to start the ACME Travel demo

ACME Travel is the travel demo in the `examples/travel/` folder of Anthropic's GitHub repository anthropics/commerce-agents. The company is made up and the data is mock data. Two agents, a shopping agent for travelers and a merchant agent for a supplier, work over a single date-bound catalog of stays, flights and experiences. The shopping agent lives in a web app called the storefront, and the merchant agent lives in one called the portal.

**Step 1. Decide whether you need a key.** Chat requires `ANTHROPIC_API_KEY`, placed in the `.env` file at the repository root or in the environment. You can browse the catalog and use the portal's widgets without it.

**Step 2. Use the launcher.** One script starts the API together with the web app you choose:

```bash
python scripts/run_demo.py travel               # API :8001 + storefront :3001
python scripts/run_demo.py travel --merchant     # API :8001 + portal :3101
python scripts/run_demo.py travel --all          # both web apps over one API
```

With no flag you get the storefront on port 3001. The `--merchant` flag gives you the portal on port 3101 instead, and `--all` serves both apps from one API. The API listens on port 8001.

**Alternative to step 2. Start each piece yourself.** First run `npm ci` in `examples/`, then launch the three processes:

```bash
uvicorn travel.api.main:app --app-dir examples --reload --port 8001
(cd examples/travel/storefront-web && npm run dev)     # :3001
(cd examples/travel/merchant-web && npm run dev)       # :3101
```

The ports match those of the launcher: 8001 for the API, 3001 for the storefront and 3101 for the portal.